**Finding ambiguous lines and gaps in a quality check**

A written standard for a skill's output can contain lines that two graders would score differently, and it can omit something important. Pasting the draft into Claude and asking it to point out both kinds of weakness, with suggested changes but no rewrite, leaves the editing to the author. The author treats the feedback as advice and keeps the final say on what good means. This is how Claude Academy's AI Fluency for Scientists (beta) course refines an eval.